**I thought a 5xx always gets retried on a fixed delay by the Claude PHP library. True?**

Neither half holds exactly. The Anthropic PHP SDK does retry 5xx server errors by default, but a response header can override the status code. When a response carries `x-should-retry`, with the value `true` or `false`, the SDK follows that header instead of the status. A 5xx response marked `x-should-retry: false` is therefore not retried.

The delay isn't fixed either. Between attempts, the SDK waits as long as the `retry-after` header says. Without that header, it uses a short exponential backoff, meaning that the pause grows from one attempt to the next. By default, all of this happens within a limit of two retries.